Anthropic's article "How to scale agentic coding across your engineering organization" states that pilots of agentic coding tools need clear success criteria. It calls "How do we measure ROI?" a central question for driving adoption beyond early enthusiasts. The article also cautions against relying on lines of code written, a number that captures activity but not necessarily value.